**The book title Kostiantyn Vlasenko picked for his startup story**

"If someone wrote a book about your startup journey, what would it be titled?" Anthropic's "Day zero: founder stories" series poses this as part of the Claude Code Day Zero Questionnaire, which asks founders the same questions to learn more about them as people. In the May 1, 2026 profile, the question went to the maker of the stress management app Respiro, Kostiantyn Vlasenko. His answer was three words: "Autonomous by Design".